**Q: Am I right that the Small Business plugin's onboarding is supposed to pick up my currency and country from my books?**

Yes. The happy-path pass criteria for smb-onboard, the onboarding skill in Anthropic's Small Business plugin, require Claude to read three locale fields from the connected ledger (the bookkeeping tool): country, currency and financial year end. Claude has to say so in one line, and the three fields must be filled in on the business profile draft.

The skill's example transcript shows this right after a made-up owner connects Xero. Claude says: "I can see the business is in Australia, invoicing in AUD, with a 30 June year end — I'll keep that on file." The profile later contains:

```
Country: AU
Currency: AUD
Financial year end: 30 June
```